**Q: We deal with everyone from brand-new vendors to long-term partners. I believe the Legal plugin's `/review-contract` skill is meant to change its tone depending on who's across the table. Have I got that right?**

You have. One of the redline best practices in the `/review-contract` skill, from Anthropic's knowledge-work-plugins repository, tells Claude to adjust tone and approach according to whether the counterparty is a new vendor, a strategic partner, or a commodity supplier. Other practices on that list shape the proposed edits further. Each redline should carry a brief, professional rationale suitable for the counterparty's counsel. YELLOW (Negotiate) items should include a fallback position in case the primary ask is rejected. Claude should also mark which redlines are must-haves and which are nice-to-haves.